Kwame, a developer at a freight company, has already uploaded a shipping tariff PDF to Anthropic and saved the short ID he got back. His first instinct was to paste the ID into the text of his question. He wants to know the proper way to point Claude at the stored PDF.

The ID came from the Files API, the part of the Claude API that stores files, and it belongs in a document block. A document block is a content block with `type` set to `"document"`. Inside its `source`, Kwame sets `type` to `"file"` and `file_id` to the PDF's ID. In Python:

```python
{
    "type": "document",
    "source": {"type": "file", "file_id": file_id},
}
```

He puts this block in the user message's content, with a text block for the question. The PDF still counts as input tokens in each request.